**What belongs in the default branch when I parse how a workflow run ended?**

You need two defaults, one per level. In Claude Managed Agents (beta), `result` on `workflow_run.status_ended` can hold values your code doesn't know. An unknown `result.type` means the run ended some other way. An unknown `error.type` still counts as an error. This Python function works on the parsed JSON:

```python
def describe(result):
    if result["type"] in ("completed", "stopped"):
        return result["type"]
    if result["type"] == "error":
        # any error type, known or not, is an error
        return "error: " + result["error"]["type"]
    return "ended some other way"
```

In both fallback cases the run is over, so stop tracking it as open.